**What Claude Desktop does when a policy limit is missing on the device**

The on-device policy check in Claude Desktop 5.1231.0 or later reports problems without stopping work. When a limit from the organization's Claude Desktop policy is absent from the Claude Code managed settings that replace it, the session continues. Claude Desktop shows a message in a Code session (Claude tab sessions show none) and records a warning on the device. The organization's collector gets an event too, provided that `otlpEndpoint` is set and `otlpDesktopLogLevel` isn't `off`.